**Comparison: four cases of two competing values in the morning production report**

The daily-production-report skill in the Claude for Manufacturing plugin meets several situations with two candidate values or views, and it does not handle them all alike.

| Situation | What the skill tells Claude to show | The skill's reason |
|---|---|---|
| The consolidated dataset and a raw export disagree on a count | Both counts, with each one named | A discrepancy is a finding about the export, not a number to choose between |
| Downtime can be sorted by total minutes or by frequency | Both rankings, always | A single ranking hides whichever problem it does not sort by |
| Plan and output spell a part differently, with no approved normalization | Both spellings verbatim, with a provisional variance | Dropping the row makes output against plan look broken; a silent join applies an unapproved fix |
| Scrap is in `box12` and standard cost is per `each` | No price; the cell reads "unpriced — unit conflict" | Both prices would be guesses, and the larger gets repeated |

In the first case the consolidated dataset is still the primary input, carrying freshness and classified key mismatches, while the plan, output and downtime exports give rows at their native grain. In the second, one long outage can total the same minutes as forty chronic small stoppages, and the chronic ones are usually the more fixable.

For part numbers, normalizations already approved in the dataset or on the plant profile's `### Approved normalizations` list are used as they stand. Every other one needs a yes, and rows and totals remain provisional until it is given.

The unit conflict is the case where two values are withheld. The scrap quantity is reported in its own unit without conversion, the same rule the `data-consolidate` skill applies at the join.